Three role-aligned goals for 30 days, two goals for 60 days and two for 90 days give a new hire seven targets to fill in. Alongside them, a Tools Access Needed table tracks each tool the person requires, the level of access and a checkbox showing whether it has been requested. Both the goal slots and the table come from the plan template used by `/onboarding`, a skill in the `human-resources` plugin of Anthropic's GitHub repository anthropics/knowledge-work-plugins.